**I turned Claude off for every channel but one, yet people tell me they can still message it privately in Slack. Did I miss a setting?**

You did. Claude Tag's per-scope switches, the ones for a channel, a workspace, or all channels, don't cover one-to-one DMs from members who have connected a Claude account. Those DMs run on the member's own account. To close them off as well, turn off the **Allow direct messages** toggle.

Members who haven't connected a Claude account are a separate case, and a separate control stops their direct messages. That case deserves attention, because a DM from a member without a connected account can bill to your organization.